**Two thread status events: running and rescheduled**

`session.thread_status_running` reports that a thread has started activity. `session.thread_status_rescheduled` reports that a thread met a retryable error and is rescheduling. Both belong to Claude Managed Agents (beta) multiagent sessions, in which the coordinator and each subagent have a thread, meaning a context-isolated event stream. They are delivered on the session stream, and each one identifies its subject through the same two fields, `session_thread_id` and `agent_name`.